**My Claude Code conversation is getting long. I want to shrink the old part but keep my last few exchanges word for word. Possible?**

Open the Rewind menu with `/rewind` and use "Summarize up to here". Claude Code 2.1.141 added that option on May 13, 2026. It compresses the earlier context while keeping recent turns intact, so the older stretch of the conversation becomes a summary and the exchanges you're still working from stay as they are. If the option isn't in your Rewind menu, run `claude --version` to see whether your installation is older than 2.1.141.